**The claude-for-msft-365-install plugin**

claude-for-msft-365-install is a plugin for Claude Code, found in the anthropics/financial-services repository on GitHub. It is the recommended and fastest way to set up a custom OpenTelemetry collector for a direct provider deployment of Office agents on Microsoft Office (Amazon Bedrock, Google Vertex AI, or a gateway). The plugin walks an administrator through generating the add-in manifest, registering Entra extension attributes, and standing up a bootstrap endpoint, with `otlp_endpoint` and `otlp_headers` pre-wired.